Coexistence evaluation looks past the new Agent Skill to the Skills that Claude already has, and checks whether the addition degrades them. The typical failure comes from the new Skill's description: it is written too broadly, so it steals triggers from existing Skills. A trigger here means the activation of a Skill in response to a query. Enterprises should gate deployment on this dimension.